# How to Write "How it was built" for a claude-code-playground Entry

Entries in anthropics/claude-code-playground, the Anthropic DevRel team's GitHub repository of Claude Code setups, skills and demos, use a README template with a section called "How it was built". The repository is not yet open to outside contributions.

**Prepare the file.** Copy `_template/README.md` into your entry's folder and name the copy README.md. The section to complete looks like this:

```markdown
## How it was built

- **Model:** the publicly available model(s) used, by public name. Anything built before a launch must be re-run on the public model before it lands here.
- **Prompt(s):** the exact prompt(s), inline or in a `prompts/` folder.
- **Transcript:** link to the session transcript if it can be shared, otherwise say why not.
- **Iterations:** what you tried, what did not work, and what you changed. This is the most useful part; do not skip it.
```

**Name the model.** Use the public name of each publicly available model. If the work predates a launch, run it again on the public model first; it cannot land in the repository otherwise.

**Give the prompts exactly.** Place them in the README itself or in a `prompts/` folder.

**Account for the transcript.** Link to the session transcript when sharing is possible. When it is not, write down the reason.

**Describe the iterations.** Record your attempts, the ones that failed and the changes you made. The template singles this item out as the most useful part and tells authors not to leave it out.

**Finish.** Complete all remaining sections, remove the template's comments, and go through PREFLIGHT.md before you open the pull request.